**Common Room in the Claude Marketplace**

Common Room appears in the Claude marketplace as a connector plugin under the tagline "Your GTM Copilot", where GTM is the usual abbreviation for go-to-market. Its listing describes two purposes. One is to embed buyer intelligence directly within Claude, and the other is to let the user act on that intelligence.

Research is the first capability that the listing names. A user can look into accounts and contacts, bring buying signals to the surface and browse activity history. All three are done through natural language, so a request takes the form of an ordinary sentence written to Claude.

The connector also covers reporting. It can report on the activity of the user's team and tie that activity to pipeline.

Common Room makes a specific claim about where its answers come from. In the listing's words, "Every result is grounded in real context, real prioritization, and real revenue opportunity directly from your CRM fields, scores, enrichment, and signals". CRM stands for customer relationship management, the system in which a company keeps its customer records. The four inputs named in that sentence are the fields of the user's CRM, scores, enrichment and signals. The stated purpose of this grounding is that users always know what is actually happening in their accounts. That statement is Common Room's own description of its product, made on its marketplace listing.